**Reply to a forum post: "I forgot to mount a CSV. Do I have to start a new session?"**

No. In Claude Managed Agents (beta), a resource is something attached to a session, such as an uploaded file, and the Claude PHP SDK can add one to a session that is already open:

```php
$resource = $client->beta->sessions->resources->add(
    $session->id,
    type: 'file',
    fileID: $file->id,
);
```

Keep `$resource->id`, which looks like `sesrsc_01ABC...`. Detaching uses that ID rather than the file ID, and the session goes in a named argument:

```php
$client->beta->sessions->resources->delete($resource->id, sessionID: $session->id);
```

You also asked how to check what is attached. List the resources and walk through `->data`. One entry type needs care: a `memory_store` entry has no `id`, so skip it before you read that property.

```php
$listed = $client->beta->sessions->resources->list($session->id);
foreach ($listed->data as $entry) {
    if ($entry->type === 'memory_store') continue;
    echo "{$entry->id} {$entry->type}\n";
}
```

Your last question was about fetching the session's files once the agent is done. That goes through a different client, `$client->beta->files`. The list call takes the session ID as `scopeID:` along with the `managed-agents-2026-04-01` value in `betas:`.

```php
$files = $client->beta->files->list(
    scopeID: 'sesn_abc123',
    betas: ['managed-agents-2026-04-01'],
);
$content = $client->beta->files->download($files->data[0]->id);
file_put_contents('output.txt', $content);
```

Replace `'sesn_abc123'` with your own session's ID. `download()` receives the file ID positionally, and whatever it returns can be handed directly to `file_put_contents()`. The snippet saves the first file in `->data`.